**Symlinks in `.claude/rules/`**

The `.claude/rules/` directory in Claude Code supports symlinks, so one shared set of rules can be linked into multiple projects. A link can point at a directory or a single file:

```bash
ln -s ~/shared-claude-rules .claude/rules/shared
ln -s ~/company-standards/security.md .claude/rules/security.md
```

A symlink whose target lies outside your working directory is treated like an external import. Its rules stay unloaded until you approve external imports for the project. After approval, only the linked rules that have no `paths` frontmatter field load.